Cutting the token bill of a Claude workload in half is possible when the work does not need an immediate reply, for example summarizing thousands of articles overnight. Claude Platform charges 50% of standard prices on all token usage for Messages API requests that are processed asynchronously in a batch. The trade is timing, since answers are fetched afterward instead of returned with the call. The feature that offers this is the Message Batches API, reached at `POST /v1/messages/batches`.